**Q: I'm new to this. Does Minutes Conversation Memory only handle recorded meetings, or can I also talk to type? And what happens to a live transcript once I'm done?**

A: You can talk to type. Minutes Conversation Memory, listed in the Claude marketplace, offers dictation that types straight at your cursor, and it uses the same local engine that transcribes meetings on your machine. The tools `start_dictation` and `stop_dictation` are among those in its listing.

As for live sessions, when you stop one, Minutes promotes it into a diarized, summarized meeting. Diarized means that the transcript is labeled by speaker. The listed tools also include `start_live_transcript`.